**Symptom lookup: requests that use a token from the `ant` CLI**

The `ant` CLI can print the OAuth token from its login with `ant auth print-credentials`, for use by curl or an SDK script calling the Claude API. Find the symptom, then apply the fix.

| Symptom | Cause to check | Fix |
|---|---|---|
| Empty response or HTTP/2 protocol error | The command ran with no flag, so the whole credentials JSON landed in the `Authorization` header. | Build the header with `ant auth print-credentials --access-token`. |
| 401 on a raw HTTP call | The request has no OAuth beta header. | Try adding `anthropic-beta: oauth-2025-04-20`. |
| The script uses an API key after an `--env` export | `ANTHROPIC_API_KEY` beats `ANTHROPIC_AUTH_TOKEN` when both are set. | Unset the key before evaluating the output. |
| A long job stops authenticating partway through | The exported token is short-lived and nothing refreshes it in the variable. | Call `print-credentials` again ahead of expiry. |

The 401 row concerns hand-built requests. The Python and TypeScript SDKs supply that beta header themselves whenever their credential is an OAuth or federation token.

Compare a failing curl command with this baseline, which omits the beta header:

```sh
curl https://api.anthropic.com/v1/messages \
  -H "Authorization: Bearer $(ant auth print-credentials --access-token)" \
  -H "anthropic-version: 2026-10-21" \
  -H "content-type: application/json" \
  -d '{"model": "claude-opus-5-6", "max_tokens": 1024, "messages": [{"role": "user", "content": "Hello"}]}'
```